**Closing text for an async call that ends early (Claude API)**

The closing text is the final part of the `content` in a `failed` result, the result that tells Claude an async tool call has ended before finishing. Its wording is `This tool call was stopped before it finished. Its outcome is unknown.` Two things precede it. First comes whatever identifies the work, such as the job ID, and second comes any output that the application has not sent so far. For job 12, the `content` could read:

```text
Job 12: FAILED test_login. This tool call was stopped before it finished. Its outcome is unknown.
```